# Four Ways to Read a Competitor's Message, Compared

Anthropic's knowledge-work-plugins repository contains a marketing plugin whose competitive-brief skill gives Claude several frameworks for examining what a competitor says about itself. Four of them look at similar material and ask different questions.

| Framework | What it records |
|---|---|
| Value Proposition Comparison | Promise, Evidence, Mechanism, Uniqueness |
| Narrative Analysis | Villain, Hero, Transformation, Stakes |
| Messaging Strengths and Vulnerabilities | Clarity, Differentiation, Proof, Consistency, Resonance |
| Positioning Statement Framework | One templated sentence per company |

The **Value Proposition Comparison** documents the claim itself. Promise is what the competitor says the customer will achieve. Evidence is how it proves that, such as data, testimonials or demos. Mechanism is how the product delivers on the promise, and Uniqueness is what the competitor claims only it can do.

**Narrative Analysis** treats the message as a story arc. The Villain is the problem or enemy positioned against (status quo, legacy tools, complexity). The Hero may be the customer, the product or the team. Transformation is the promised before/after, and Stakes are what happens if you do not act. The skill says this reveals positioning strategy and emotional appeals.

**Messaging Strengths and Vulnerabilities** assesses how well the message works. It asks whether a first-time visitor can understand what the company does in 5 seconds, whether the positioning is distinct or generic, whether claims are backed by evidence, whether messaging is consistent across channels, and whether it addresses real customer pain points.

The **Positioning Statement Framework** covers the user's company as well as each competitor. The statement is defined or reverse-engineered with this template:

> For [target audience], [product/company] is the [category] that [key benefit/differentiator] because [reason to believe].